**The sample `meeting.started` payload in the Zoom plugin**

The `meeting.started` webhook payload shown in the partner-built Zoom plugin's meeting-lifecycle example has three top-level fields: `event`, `event_ts` and `payload`. Inside `payload` are `account_id` and an `object` describing the meeting through `id`, `uuid`, `host_id`, `topic`, `type`, `start_time`, `duration` and `timezone`. The plugin lives in anthropics/knowledge-work-plugins.

```json
{
  "event": "meeting.started",
  "event_ts": 1707486720000,
  "payload": {
    "account_id": "abc123",
    "object": {
      "id": "93123456789",
      "uuid": "xyzAbC1234==",
      "host_id": "def456",
      "topic": "Q1 Planning Meeting",
      "type": 2,
      "start_time": "2025-03-15T14:00:00Z",
      "duration": 60,
      "timezone": "America/New_York"
    }
  }
}
```